# Help desk FAQ: life after a Claude Code sign-in to Claude for Government

These answers concern Claude Code in Claude for Government, where it is in early access and users sign in through the **Cloud gateway** screen.

**Why did Claude Code restart after I approved in the browser?**
The restart applies your organization's settings. The terminal may first show **Signed in to Cloud gateway as** with your email address, which you accept with **Yes, continue**. It then reports **Connected to Cloud gateway**, fetches the settings, and restarts.

**What is "Managed settings require approval"?**
Claude Code asks users to approve some organization settings, a Telemetry endpoint among them. The prompt shows up initially and returns each time those settings change. Answering **No** closes Claude Code.

**Will that prompt stall a scripted run?**
It will not. An unattended run such as `claude -p` applies the settings without asking.

**How long do I stay signed in?**
Thirty days is the ceiling. The sign-in ends sooner if your organization's Session idle timeout or Maximum session length is reached, if your account is deactivated, or if an administrator signs you out. Enter `/login` at the Claude Code prompt to sign in again.

**What happens on a seventh sign-in?**
If six of your Claude Code sign-ins are active when you start another, the one nearest its expiry ends.

**Does the VS Code extension cover everything I need?**
To sign in through the gateway in a terminal you also need the standalone command-line tool. The extension's copy of Claude Code follows the device's managed settings and has to meet the 2.1.336 minimum. The version number beside the extension in VS Code's **Extensions** view is the version of the copy it bundles.